Priya, an office manager at an architecture firm, tries to link her work Outlook and SharePoint to Claude. She signs in to Microsoft, then sees "Authorization with the MCP server failed" along with a reference code beginning with `ofid_`.

For Claude's Microsoft 365 connector on a work or school account, this is one of the ways a Microsoft Entra Conditional Access block appears. Conditional Access policies are the sign-in rules that her firm's Entra administrators set for their tenant. Priya should copy the full `ofid_` code, because Anthropic's Support team can look it up, and tell her administrator that a policy may be blocking the connection.

If the same kind of code came from a different connector, it wouldn't point to the same cause. An `ofid_` code from another connector doesn't by itself mean Conditional Access is blocking it.